**How to get from a tested rulebook to a running binary with the Claude Code Migration Kit**

These instructions cover Steps 3 to 5 of the Claude Code Migration Kit, for a target whose compile is batched.

1. Confirm that `migration/manifest.tsv` exists. It is a Step 1 output: prompt 01's closing action generates it from the dependency map's order with `scripts/make_manifest.py`.
2. Start Step 3 (Translate everything) with `prompts/04`. The kickoff is short on purpose, because at this stage the rulebook of translation decisions is the prompt.
3. Let `scripts/queue_runner.mjs` handle the queue. The work remaining is every manifest entry that has no output file on disk yet.
4. Leave the compiler off during translation. It grades everything in Step 4. The exception is a target with a cheap typecheck, where Step 4 dissolves into Step 3.
5. Run Step 4 (Compile) with `prompts/05-survey-build.md`. A single scripted survey build compiles everything and emits the errors as a machine queue, sliced by module, leaves-to-root.
6. Start `scripts/build_daemon.sh` once, yourself. It is the standard transport while the denies (the configured bans on expensive operations) are active. It rebuilds when the tree changes, and the fixer agents consume the numbered `migration/build-output-rN.txt` files.
7. Keep the parallel fixers away from the compiler. Only the daemon that owns the build runs it. Repeat until the build is clean.
8. Move to Step 5 (Run it): hello world first, then the smallest end-to-end command the binary supports. Cheap proofs come before expensive ones.

The kit's README records an early test in which a human relayed every build by hand, and calls that "fine for a couple of rounds, not for fifty."